**`checkTranscriptionFeatures()` in the Zoom plugin's Windows example**

`checkTranscriptionFeatures()` is a function in the Zoom plugin's Windows Meeting SDK captions example (anthropics/knowledge-work-plugins). It returns at once if the caption controller pointer is null, and otherwise prints the results of seven availability checks on `IClosedCaptionController`, the Zoom Meeting SDK's caption interface: `IsCaptionsEnabled()`, `IsLiveTranscriptionFeatureEnabled()`, `IsMeetingManualCaptionEnabled()`, `IsMultiLanguageTranscriptionEnabled()`, `IsReceiveSpokenLanguageContentEnabled()`, `IsRequestToStartLiveTranscriptionEnabled()` and `IsTextLiveTranslationEnabled()`. Each result appears on its own labelled line, as the opening lines show.

```cpp
if (!g_captionController) return;

std::cout << "=== Transcription Features ===" << std::endl;
std::cout << "Captions enabled: " 
          << g_captionController->IsCaptionsEnabled() << std::endl;
std::cout << "Live transcription feature: " 
          << g_captionController->IsLiveTranscriptionFeatureEnabled() << std::endl;
```